To learn whether a draft had passed review, a board-game publisher's script scanned the agent's messages for phrases like "all done." The agent writes rulebooks, and the phrase matching was unreliable.

Claude Managed Agents (beta) reports the verdict as structured data. In a session with an outcome (a task and rubric sent through `user.define_outcome`), the event `span.outcome_evaluation_end` signals that the grader finished one iteration. Its payload includes:

- `outcome_evaluation_start_id`, the ID of the start event (an empty string if an interrupt arrived before evaluation started)
- `outcome_id` and `iteration`
- `result`, which determines what happens next
- `explanation` and `usage`

The script should branch on `result`. One such event covers a single iteration, so a `needs_revision` result means the agent starts another. In Python, with the event's JSON as a dictionary:

```python
if event["type"] == "span.outcome_evaluation_end":
    print(event["outcome_id"], event["iteration"], event["result"])
```